`allow` is the answer with which a Claude Code hook delivered from the Enterprise Admin Console (Claude Code 2.1.336 or later) approves a tool call. Claude Code then runs that call and doesn't ask the developer, unless a deny rule or an ask rule matches it. One consequence deserves care: a Bash command approved by the hook runs outside the sandbox by default.